An existing Anthropic commitment and pay as you go are the two ways to pay Anthropic for Claude usage in ClickHouse Cloud once a Claude Platform organization has been linked there, although some credits can't be used. A subscription charged by ClickHouse Cloud, if there is one, is not included and is billed separately. These terms belong to linked billing, a beta feature that ClickHouse Cloud supports.